**Federation inputs of the Claude Code GitHub Action**

Four inputs configure workload identity federation, in which the Claude Code GitHub Action exchanges the workflow's GitHub OIDC token for Claude API access:

| Input | Value | Note |
| - | - | - |
| `anthropic_federation_rule_id` | Federation rule ID, `fdrl_...` | |
| `anthropic_organization_id` | Anthropic organization ID | |
| `anthropic_service_account_id` | Service account ID, `svac_...` | Optional |
| `anthropic_workspace_id` | Workspace ID, `wrkspc_...` | Optional in one case |

The service account ID can be omitted because the federation rule created in the Claude Console already targets a service account. The workspace ID can be omitted when the rule targets a single workspace.